`enabled: false`, passed to `BetaManagedAgentsWebFetchToolConfigParams::with()` or `BetaManagedAgentsWebSearchToolConfigParams::with()`, turns off the `web_fetch` or `web_search` tool of a Claude Managed Agents agent in PHP (SDK 1.0.0+). Each tool has its own entry in the toolset's `configs` array, and `enabled: true` turns that tool on.

```php
configs: [
    BetaManagedAgentsWebFetchToolConfigParams::with(enabled: false),
    BetaManagedAgentsWebSearchToolConfigParams::with(enabled: false),
],
```

Enable a web tool only when the job as described needs the web. For a general-purpose or open-ended job, both stay off.